**Claude is silent in Slack channels although a limit is set**

On a Team plan, Claude doesn't respond in Slack channels until the organization's usage balance is funded, whatever cap an admin has entered. The cap only bounds what Claude Tag may draw from that balance in each billing period and adds no money to it. Admins looking for the cap won't find it with the main Claude Tag settings, because the spend limit lives on the usage page at `claude.ai/admin-settings/usage/claude-tag`.